**The `<p:sp>` shape element in the pitch-deck skill**

`<p:sp>` is the element that represents a shape in the PowerPoint XML patterns of the pitch-deck skill (Pitch Agent plugin, anthropics/financial-services). It contains `<p:nvSpPr>`, which holds `<p:cNvPr>` with the shape's `id` and `name` along with `<p:cNvSpPr/>` and `<p:nvPr/>`, and it contains `<p:spPr>`. Within `<p:spPr>`, `<a:xfrm>` carries `<a:off>` for position and `<a:ext>` for size, both measured in EMUs, a unit with 914400 to the inch. Each shape ID must be unique on its slide.

```xml
<p:sp>
  <p:nvSpPr>
    <p:cNvPr id="11" name="Arrow Down"/>
    <p:cNvSpPr/>
    <p:nvPr/>
  </p:nvSpPr>
  <p:spPr>
    <a:xfrm>
      <a:off x="2500000" y="3000000"/>
      <a:ext cx="300000" cy="500000"/>
    </a:xfrm>
    <a:prstGeom prst="downArrow">
      <a:avLst/>
    </a:prstGeom>
    <a:solidFill>
      <a:srgbClr val="E67E22"/>
    </a:solidFill>
  </p:spPr>
</p:sp>
```